An organization in which technical barriers no longer limit innovation is what one company is creating, according to an Anthropic case study about the coding tool Claude Code. The method described is access: thousands of employees receive AI able to code autonomously and to significantly augment what engineers can do. Anthropic offers the approach as a blueprint for enterprise transformation. It belongs to the Japanese technology company Rakuten, which calls its company-wide AI strategy "AI-nization."